**The result of `resources/templates/list` in MCP**

An example `resources/templates/list` result in the Model Context Protocol (MCP) specification, version 2026-07-28, has five fields. `resultType` is `"complete"`, and `resourceTemplates` is the array of templates, each a URI pattern for parameterized resources. `nextCursor` points to the next page, while `ttlMs` and `cacheScope` are the caching fields.

```json
{
  "jsonrpc": "2.0",
  "id": 3,
  "result": {
    "resultType": "complete",
    "resourceTemplates": [
      { "uriTemplate": "file:///{path}", "name": "Project Files" }
    ],
    "nextCursor": "next-page-cursor",
    "ttlMs": 300000,
    "cacheScope": "public"
  }
}
```

The values `300000` and `"public"` are the ones used in that example.